**Built-in GitHub tools in Claude Code cloud sessions**

The built-in GitHub tools in Claude Code cloud sessions let Claude read issues, list pull requests, fetch diffs, and post comments, with no setup required. They authenticate through the GitHub proxy, which supplies credentials on outbound GitHub requests, using whichever GitHub authentication method you configured. As a result, your token never enters the container where the session runs.